**Q: I'm an Owner of our Claude Team org and I just submitted my own plugin to be published. Where do these requests go, and can I approve mine?**

Requests to publish a plugin to the organization wait under **Requests** in **Organization settings**. You can't review a request that you submitted yourself, even as an Owner, so someone else with review rights has to approve or deny it. On Team, that means another Owner or the Primary Owner. On Enterprise, Owners and Primary Owners can review, and so can any member whose custom role includes managing the organization's libraries. **Requests** appears as a tab on the **Plugins & skills** page or as a separate page in the **Library** group, depending on your layout.